The Security posture endpoint of the Compliance API (`GET /v1/compliance/organizations/{organization_id}/security_posture`) returns results for an organization's security controls, evaluated when the request arrives. Request-time evaluation has a limit: a change from the last few minutes might not show. A response whose `evaluated_at` time is later than a recent edit can therefore still reflect the state from before that edit.